# Questions about customer-managed keys and Compliance API transcript reads

These answers cover the Compliance API messages endpoint for local sessions (sessions that run on users' machines) in organizations that use customer-managed encryption keys.

**What does the API return when it cannot decrypt a transcript?**
It returns a 503 of type `overloaded_error` with the message "Captured content is temporarily unavailable. Try again shortly." Every page holding content that the key cannot decrypt gets this response, and it continues as long as the key is unusable. A disabled, revoked, destroyed or unreachable key can each cause it.

**Does that message always point to the key?**
No. It means only that transcript content cannot be returned right now, and usually that passes. Start with exponential backoff and keep the same `page` cursor, since the failed request delivered no data.

**Is there a field that identifies a key problem?**
There is none. The wording matches the transient case exactly, and an unusable key never shows up as `not_captured`. Repetition for one organization is the only evidence.

**What should the exporter do once the error keeps recurring?**
Treat it as persistent. Stop walking that organization's transcripts and look at the key's status in your key management service.

**Does the whole export have to stop?**
No. Transcripts from other linked organizations can still be read, and session metadata is unaffected everywhere, including in the organization with the key problem.

**When is it time to contact Anthropic?**
Only when the error continues while the key is usable. At that point, contact your Anthropic representative and supply the `request-id` response header. Service-wide incidents are posted at status.anthropic.com.